**A parent organization's key and reports by project**

A parent organization's key reports across its child organizations in Claude Platform's Usage and Cost Analytics API, and it supports the beta reports by project (header `analytics-usage-cost-2026-08-24`). It can group by `claude_project_id` and filter by `claude_project_ids` (curl: `claude_project_ids[]`; java: `claudeProjectIds`; php: `claudeProjectIDs`; csharp: `ClaudeProjectIds`; go: `ClaudeProjectIDs`). One condition applies to both: every organization that the request reads must have access to project tags. If any of them lacks it, the response is a `400` error.